**The model × effort grid for a Claude cost search**

The model × effort grid lays out the candidate configurations for a staircase walk, a search for the cheapest acceptable Claude setup. Its rows are model tiers ordered by capability, and its columns are effort notches running from low to high. A quality floor is pre-registered, meaning fixed before the search. The cells that clear the floor make up an upper-right region, and the cheapest acceptable cell lies near the lower-left boundary of that region.